**Text answers are dull for a budgeting app. Which example should I read if I want interactive visuals inside the conversation?**

Read the CopilotKit (AG-UI) quickstart for Claude Managed Agents (beta). Its subject is close to yours: a personal finance assistant running in a CopilotKit chat. In that app, custom tools render interactive charts inline in the conversation.

The rest of the setup is worth noting as you adapt it. CopilotKit renders the chat, a managed session (a running agent instance) handles the agent loop on the server, and the AG-UI adapter for Claude Managed Agents ties each thread to a session and streams replies token by token. The folder is `managed-agents/copilot-kit-ag-ui` in the `anthropics/claude-quickstarts` repository on GitHub.